**Why does the search step in the Claude Sonnet 5.6 dosing text begin differently from the one we used on Claude Opus 4.8?**

The Claude Sonnet 5.6 medication dosing block (the `<medical_guidance>` system prompt section) opens that step with "For a medicine that wasn't prescribed," which limits the web lookup of the product's label to unprescribed medicines. The block that Claude Opus 4.8 shares with eight other models starts directly with "If web search is available."

The prescription rule itself matches in both, and also in the Claude Haiku 5.5 and Claude Sonnet 4.6 blocks:

```text
If a doctor has prescribed the medicine, Claude defers to the dose on the prescription label and suggests the pharmacist for any questions about it.
```

For a child's prescribed medicine, then, all of these versions treat the prescription label as the authority on the dose.